**Q: I want my own figures to match the look of the ones the initiating-coverage skill produces. What style, resolution and font sizes does it set by default?**

The Python script header in Task 4 (Chart Generation) of the initiating-coverage skill, in the equity-research plugin of the anthropics/financial-services repository, sets these globally. Here `plt` is matplotlib.pyplot and `sns` is seaborn:

```python
plt.style.use('seaborn-v0_8-darkgrid')
sns.set_palette("husl")

DPI = 300
FIGURE_WIDTH = 10
FIGURE_HEIGHT = 6
TITLE_FONT_SIZE = 14
AXIS_FONT_SIZE = 12
LABEL_FONT_SIZE = 10
```

In words, the charts use the `seaborn-v0_8-darkgrid` style with the `husl` color palette, a resolution of 300 DPI and a figure size of 10 by 6. Font sizes step down from 14 for titles to 12 for axes and 10 for labels.